**Prompt engineering and prompt evaluation for Claude applications**

A well-written prompt is only the starting point for an application built on Claude. Reliable AI applications depend on two practices that complement each other: prompt engineering, which supplies techniques for writing better prompts, and prompt evaluation, which measures how well those prompts actually work.

*Prompt engineering* is the craft side. It is a set of best practices for writing a prompt and then improving it, and its aim is that Claude understands exactly what is being asked and how it should respond. Multishot prompting is one technique in this toolkit, and structuring a prompt with XML tags is another. There are many more approaches besides these two.

*Prompt evaluation* is the measurement side. It is automated testing that returns objective metrics on whether a prompt is effective, so a developer no longer has to guess. Evaluation supports three activities:

- testing a prompt against expected answers
- comparing different versions of the same prompt
- reviewing outputs for errors

The two practices answer different questions. A developer who asks "how can I make this instruction clearer to Claude?" is doing prompt engineering. A developer who asks "is this prompt effective, and is it better than the previous version?" needs prompt evaluation. Restructuring a prompt with XML tags, for example, is an engineering step, while comparing the restructured version with the original through automated tests is an evaluation step.